Approving and setting are distinct operations in the Claude Enterprise Spend Limits API, even though they touch the same data. `POST /v1/organizations/spend_limit_increase_requests/{id}/approve` writes the member's per-user spend limit row and resolves the request. `POST /v1/organizations/spend_limits` writes that identical row, but it does not transition a pending increase request. Both are `POST` calls, so the Enterprise Admin API key needs the `write:spend_limits` scope.